In Claude Managed Agents, `POST /v1/agents/{id}` is the update call for an agent, the persisted object that holds a model, system prompt, tools, MCP servers and skills. Whenever this call changes the agent, it records a new version. Versions are immutable and numbered with sequential integers: numbering begins at 1 and goes up with each update that alters something. If the request leaves the agent exactly as it was, no version is added and the response carries the current one.